**Claude Code commands**

Commands in Claude Code are instructions that control the tool from inside a running session. They give quick access to actions such as switching models, managing permissions, clearing context and running a workflow. Typing `/` opens the command menu with the commands available to you, and adding letters after the slash filters that list. The menu is not exhaustive: Claude Code keeps a few commands hidden from it until you type their full name.